**Our organization verified its domains already. Will publishing another Linked billing app make us add DNS records all over again?**

Not if the existing proofs cover everything. When you publish a Linked billing app (Claude Platform OAuth, beta), the Claude Console leaves out the **Prove your domain** step if your organization's proven domains cover the app's homepage and each redirect URI that isn't local. Local means `localhost`, `127.0.0.1`, or `[::1]`, and a proven domain covers its subdomains too.

That situation also relaxes another rule. Ordinarily, non-local redirect URIs must be on the homepage's domain or one of its subdomains at publishing time. When already-proven domains cover them all, the redirect URIs can sit on a different domain from the homepage.